The prefix `claudeai-` is reserved in Claude Code for plugin marketplaces hosted on claude.ai. For any other marketplace whose name begins with it, `claude plugin marketplace add` refuses the addition and prints:

```text
Cannot add marketplace "<name>": names starting with "claudeai-" are reserved for marketplaces hosted on claude.ai
```

The `<name>` placeholder stands for the marketplace's name.